**Q: How long does "Allow for this task" last? I thought quitting Claude Desktop always wiped it.**

It depends on the version. In Claude Desktop on third-party (3P) deployments, when a built-in write tool has no `toolPolicy` (the administrator's per-tool approval setting), the prompt in a task or chat can offer **Allow for this task** from version 19.28495.1 onward. The approval covers that tool until you archive or delete the task or quit Claude Desktop.

In Claude Desktop 20.24353.0 or later, quitting no longer always ends it. The approval can still apply after you quit and reopen the app, for up to four hours after you gave it, unless `mcpPersistentAlwaysAllowEnabled` is `false`.